Before approving a new add-on for her team, an IT lead at a regional retailer wants a short inventory of what it can be asked to do. Her team uses Claude and runs its automations on Automation Anywhere.

The Claude marketplace listing for the Automation Anywhere Code plugin shows four skills: build, explain, improve and onboarding.

The "build" skill creates Automation Anywhere solutions from a plain-language description or a design document (PDD or SDD), directly in Control Room through its API. The "explain" skill writes up a Process, and everything it calls, as a full Process Design Document in markdown. With "improve", a user reviews, records and shares what the plugin has learned from real work. Finally, "onboarding" is a guided, one-time-per-machine setup that connects "build" to a real Control Room tenant using the Control Room URL, username and API key.